cloudflared, the Cloudflare connector in an MCP tunnel stack on Claude Platform (research preview), only dials out. It initiates outbound-only connections to the tunnel edge, and over them carries encrypted traffic from Anthropic to your proxy, which forwards it to your Model Context Protocol (MCP) servers. Its runtime requirement is outbound port 7844 on TCP and on UDP, to the tunnel edge ranges `198.41.192.0/19` and `2606:4700:a0::/44`.